Raising effort when a hard step arrives can be cheap or expensive on the Claude API, depending on where the change is made. Switching `effort` at the top level of the request breaks the prompt cache. Anthropic priced that at up to $1.02 USD with about 100,000 tokens cached, 20 to 40 times the cost of making the switch in a message, which reached at most $0.026 USD; the models were Claude Opus 5.5, Claude Sonnet 5.5 and Claude Fable 5.1. The in-message form is in beta, needs a check for model support, and is called per-message effort.